**Tennessee Medicaid policy: scriptable or not?**

Partly. The state Medicaid policy checklist in the fraud-detection skill of Anthropic's anthropics/healthcare repository describes TennCare, Tennessee's program, as fully managed-care, and it lists three kinds of documents with different access. About 47 short policy PDFs can be fetched with the command-line tool curl, which gets a 200 (success) response. The Rules chapter 1200-13 is hosted on tnsosfiles, which runs on S3, and returns 403 errors, meaning the request is refused. Finally, 4 legacy TCMIS manuals sit behind an ASP dropdown. The index URL in Tennessee's row is `https://www.tn.gov/tenncare/policy-guidelines/policies.html`.